**First time reading `prefix_diff.py` output. It gave me three lines. Is that three problems or three symptoms of one?**

Count them as three edits. The script compares a first-break pair, the two Claude API requests between which a conversation first lost its preserved thinking on a model such as Claude Fable 5.2. Every printed line describes one edit with one site in your harness code:

```
system[0] changed at char 78
messages[0] (user) content[0] (text) changed
messages[2] (user) content[1] (text) removed
```

The first line means the system prompt differs starting at character 78. The second means the opening user message was altered. The third means a text content block was removed from a later user message. Find the code responsible for each line and fix it separately.